A `compaction` block holds the summary produced by threshold compaction, the beta Claude Messages API feature (`compact_20260112` edit, header `compact-2026-01-12`) that condenses older context at a token threshold. On a request with `pause_after_compaction` enabled, the block also marks that the API paused. A typical paused response contains only this block and has the stop reason `compaction`. If safeguards block the summary, the stop reason is `refusal`, so `response.stop_reason == "compaction"` misses that case. In the Python SDK, test for the block:

```python
paused = any(block.type == "compaction" for block in response.content)
```